**OpenSTAAD MCP Server: speed and coverage**

The OpenSTAAD MCP Server, a Claude marketplace plugin for Bentley STAAD.Pro, is described in Bentley Systems' listing as "Fast and flexible". Bentley attaches two claims to that phrase. The first is that the server offers minimal latency. The second is that it can interact with every STAAD.Pro feature, on the condition that the feature is covered by the OpenSTAAD API.